# Design note: who re-opens a hidden path in Claude Desktop Code sessions

Two mechanisms can hide credentials from sandboxed shell commands in a Code session, and each is re-opened in a different place.

**Saved logins hidden by Claude Code settings.** In Claude Desktop 18.57950.2 and later, some Claude Code settings cause saved SSH and cloud logins to be unreadable to sandboxed commands. The administrator keeps access through the Claude Code managed settings on whichever machine runs the session, the device or the SSH host. `parentSettingsBehavior` must be `"merge"`, together with one of these options:

* `sandbox.credentials.preset` set to `"none"`. This also opens `~/.claude/.credentials.json`, Claude Code's own sign-in file.
* A list of paths, for example `~/.ssh`, in `sandbox.filesystem.allowRead`, used in place of the preset.

**Files hidden by the read block.** `blockReadsOutsideWorkingDirectories` (Claude Desktop 1.46388.1 or later, with Claude Code v2.1.257 or later) limits reads outside the working directories, which are the session's folder and the allowed roots. Sandboxed commands lose home-folder files there, such as `~/.ssh`, stored git credentials, signing keys, included git configuration files, and the target of a symlinked git configuration file. Git operations that depend on them fail until the user re-opens the paths, and the `"none"` preset opens nothing while this key is on.

The user does the re-opening in their own Claude Code settings. `sandbox.filesystem.allowRead` affects shell commands, while `permissions.additionalDirectories` affects file tools too. Either can reach any path, up to the whole home folder. A settings file tracked in a git repository can't re-open anything, though two Claude Code policy keys can weaken the block.